Claude Cowork tasks that ran on a user's own computer carry an extra condition on Enterprise plans in the new Claude experience, where Cowork and chat are merged. These tasks need Cowork turned on at two levels: for the user's role and for the organization. If an admin turns Cowork off at either level, the tasks still open, but only in read-only form.